How many days each hiring stage takes is what Anthropic's HR plugin calls pipeline velocity. The drop-off from one stage to the next, such as from Screen to Interview, is tracked under the name conversion rates. The question of which channels produce hires goes by the name source effectiveness. These three definitions appear in the `recruiting-pipeline` skill, part of the human-resources plugin in the anthropics/knowledge-work-plugins GitHub repository.